Server-side fallback, Signing in with Claude and the user profile endpoints are three features that Claude in Microsoft Foundry does not support, and each has a stated alternative:

- Server-side fallback (the `fallbacks` parameter): use the client-side fallback pattern.
- Signing in with Claude: create your app in an organization on the first-party Claude API.
- User profile endpoints (`/v1/user_profiles`): create the profiles on the Claude API.